**Claude Fable 5 and company-wide migrations at Block**

Claude Fable 5 marked a dividing line in Block's code migrations, according to Bradley Axen, the company's Head of AI Capabilities. Before it, he said in October 2026, "you had to have a particularly well-shaped problem for frontier models to really shine," and company-wide migrations with AI rarely panned out in 2025. In 2026, AI became a major part of how Block runs all large-scale code migrations. At Block, one migration might mean hundreds or thousands of individual pull requests across multiple repos and millions of lines of code.